Claude Duet is included in the Pro, Max, and Ultra plans during its research preview, and it shares the usage limits of those plans. Anthropic stated these terms in the Claude changelog on October 21, 2026, and tied them specifically to the preview period. Claude Duet is a new app in which Claude acts as a proactive agent, with access by waitlist starting in the US.